Switching to another Claude model, rewriting the prompt or changing a feature each calls for a fresh attempt to break a product's limit, repeating the attempt made ahead of launch. The team keeps a record of what it found. On Claude Platform this routine is the "test the limit" guardrail, which helps keep an offering non-promptable, meaning that its product restricts what end customers send, see, or both.